Samir, a security engineer, wants a plugin's catalog row in Claude Code to point at a separate file of automation rules, so he set the entry's `hooks` field to that file's path. A teammate suggested listing several items in an array.

Neither form works there. In a `marketplace.json` plugin entry, the file-path and array forms of `hooks` are not yet supported. Running `claude plugin validate <path>` on the marketplace flags `plugins[i].hooks` with this text:

```text
The file-path and array forms are not yet supported in a marketplace entry
```

The level varies. It is a Warning, or an Error when the message says that the plugin won't load. Samir reads the full message to see which case he has, since the Error means users don't get the plugin at all. In both cases he takes the path or array value out of the entry and validates again.